"The AI-native SDLC playbook" course on Claude Academy divides the software development lifecycle (SDLC) into six stages. By the end of it, a learner can identify what changes at each of those stages between a traditional SDLC and an AI-native one. The playbook's guidance comes as plays, and the course also teaches how to choose a first play from the playbook's dependency graph.